How the Zoom Video SDK is delivered to an app affects the code in two ways. The SDK global is not the same for npm and for CDN (content delivery network) delivery: npm has `ZoomVideo`, while the CDN has `WebVideoSDK.default`. In addition, a CDN/module setup needs a guard for race conditions in loading the SDK. Both points form the delivery-method check of the Video SDK 5-Minute Preflight Runbook, a file in the partner-built Zoom plugin within Anthropic's `knowledge-work-plugins` repository.